**Q: New session, empty conversation. How does the agent even know earlier notes exist?**

It looks. When you give an agent the Claude API's memory tool (`memory_20250818`), the tool automatically injects a system prompt telling the agent to view its memory directory before doing anything else. As a result, viewing `/memories` is the default first move of a new session, and that listing reveals any files that earlier sessions saved.

The Claude Cookbook context engineering tutorial (March 20, 2026) shows this in all three of its memory runs, each of which opened with `view /memories` on turn 1. In the follow-up session that shared storage with the first one, the listing returned `aging_model_organisms_comparison.md`, and the agent viewed that file on turn 2.